**I'm writing a script that polls plugin marketplaces for our Claude Enterprise org. I assumed each endpoint gets its own quota, so how hard can I hit the get-by-ID call?**

The quota is not per endpoint. Get Plugin Marketplace (`GET /v1/organizations/plugin_marketplaces/{marketplace_id}`) is limited to 300 requests per minute, and that allowance is shared by every Plugins API `GET` request and every validation request. Other Plugins API reads and validation calls draw from the same 300.

The limit is counted for the organization the key was created in. When a key has no organization of its own, the count goes against the parent organization instead. Plan your polling rate around all the Plugins API reads and validations made for that organization, not just this one script.